A screenplay co-writing tool keeps one conversation going across dozens of scenes and sends the history back with every turn, Claude's earlier reasoning included. It has run on Claude Haiku 4.5 and is about to switch to Claude Sonnet 4.6. The developer's cost estimate assumes the same input volume as before.

That assumption misses a default that differs between the models on the Claude API. Claude Haiku 4.5 strips thinking blocks, the parts of a response that hold the model's reasoning, from earlier turns. Claude 4.6 and later models, including Claude Sonnet 4.6 and Claude Opus 4.6, keep those earlier blocks in the context and bill them as input. Reasoning from scene three now remains part of the context at scene thirty, and it counts toward input charges. The estimate should include those retained blocks before the model change ships.